Computer use is both the most general and the slowest option among the common Anthropic tool patterns on Claude Platform. The slowness comes from its working method: Claude typically needs a new screenshot after each batch of actions. For that reason, narrower tools are the better choice whenever they cover the use case, and computer use is reserved for tasks where nothing else fits.